**Q: If I let Anthropic use my data to improve Claude, how long is it kept? And does clicking thumbs up or down count?**

Five years, and yes, feedback has the same period. The Privacy Policy changes that Anthropic announced for September 28, 2025 (the effective date was later moved to October 8, 2025) set a 5-year retention period for data that a user chooses to let Anthropic use to improve Claude. That choice was described for the consumer products: Claude Free, Pro, and Max, and Claude Code used with those accounts. The 5-year period also applies to feedback shared with Anthropic, and the thumbs up/down button is one example of such feedback.